The `thinking:` argument can be left out of an Anthropic PHP SDK request, and the outcome depends on the Claude model:

- Opus 4.7 and Opus 4.8 do not think.
- Opus 5 runs adaptive thinking, in which Claude decides when and how much to think, by default.
- Opus 5.5, Opus 5.6 and Sonnet 5.6 have thinking always on.

For Opus 5, Opus 5.5, Opus 5.6 and Sonnet 5.6, passing `['type' => 'adaptive']` is equivalent to omitting the argument.